**Turn budget for Resumable Messages**

A turn budget is a limit that the developer sets on one Resumable Messages turn. Resumable Messages is the Claude API beta in which a single assistant turn spans several requests. The budget matters because the API bills each request that it serves, and retries count too. Retries carry a second consequence: when a resuming request fails and is sent again, server tools can run again.